Two engineers at a fitness startup are splitting the work on a Mac app for live classes. One writes the service that issues credentials for entering a session, and she asks at what point the app will call it and what it will send.

The Zoom plugin for Claude answers this in its macOS Video SDK session join example. The token is obtained first, before the SDK is initialized, on the opening line of the `joinSession` function:

```swift
let token = try await tokenService.fetchVideoToken(sessionName: sessionName, userName: userName)
```

The request passes two values, the session name and the user name. It is awaited and can throw, so a failed fetch ends the function before `try videoSDK.initialize(with: initParams)` runs. The resulting `token` is later passed to `videoSDK.joinSession` alongside the same `sessionName` and `userName`.